An account manager is preparing an estimator for a repeat order from a customer who bargained hard last time. The old paperwork shows the final price but says nothing about the requests that the plant turned down.

The `quote-build` skill in Anthropic's Claude for Manufacturing plugin closes this gap with the instruction "Record what was declined, too." Every quote revision has a change record, and one of its entries is what did not change and was asked about, in other words the concessions that were declined. The skill tells Claude to fill in that entry alongside the changes that were made.

Its reasoning uses payment terms as the example. A customer who asked for 60-day terms and did not get them will ask again on the next order, and the estimator should walk in knowing that.